**Q: I always end up modifying lesson plans. Does Anthropic's K-12 planning skill tell me which parts of a science lesson everything else hangs on?**

It does, in the final section of the plan, "If you adapt this lesson," which comes after the exit ticket. There the `k12-lesson-plan-creation` skill names the 2–3 parts the science lesson depends on. Each is written as the part itself, in a noun phrase, with a brief reason grounded in three-dimensional learning, the combination of Science and Engineering Practices, Disciplinary Core Ideas and Crosscutting Concepts. The list includes the lesson's central representation, whether a model, diagram or data display, along with a one-sentence reason for it.